**Q: In Renewal Watcher, which piece does the date math and which one writes the report? What can each of them access?**

The Renewal Watcher template in anthropics/claude-for-legal gives these jobs to separate tiers. The `deadline-calculator` / orchestrator tier has the tools `Read`, `Grep`, `Glob` and `Agent` and no connectors. `deadline-calculator` is pure computation over two inputs: the JSON returned by `repo-reader`, the worker that reads the contracts, and the playbook configuration on disk. It has no MCP (Model Context Protocol) or web access.

`alert-writer` is the Write-holder. Its tools are `Read`, `Write` and `Edit`, it has no connectors, and it does not touch untrusted documents. It produces `./out/renewal-alerts-<YYYY-MM-DD>.md` and emits a `handoff_request` for Slack delivery.